**The Python worker for my self-hosted Claude Managed Agents environment seems to take the same key in two places. Is one of those redundant, or should it be a different secret?**

It's one secret, used in both spots. The worker authenticates with an environment key, a value shaped like `sk-ant-oat01-...` that you generate in the Console on the environment's page and supply as `ANTHROPIC_ENVIRONMENT_KEY`. The Python pattern passes it as `auth_token` to `AsyncAnthropic` and again as `environment_key` to `EnvironmentWorker`:

```python
environment_key = os.environ["ANTHROPIC_ENVIRONMENT_KEY"]
environment_id = os.environ["ANTHROPIC_ENVIRONMENT_ID"]
async with AsyncAnthropic(auth_token=environment_key) as client:
    worker = EnvironmentWorker(
        client,
        environment_id=environment_id,
        environment_key=environment_key,
        workdir="/workspace",
    )
```

Since the key is generated on the environment's page, create the environment first.